Developers who want Messages API calls to show up as OpenTelemetry spans in their own traces can get that on any of seven platforms, using any Claude model. On the AWS side, coverage includes Claude Platform on AWS, Amazon Bedrock and Amazon Bedrock (bedrock-runtime). Both the Anthropic managed and the Google managed forms of Claude Models on Google Cloud are included, as are Microsoft Foundry and the Claude API itself. The feature that produces these client-side spans is SDK tracing in the Anthropic SDK.